**Briefing: The Altimate Code Plugin for Claude**

**What it is.** Altimate Code is a plugin listed in the Claude marketplace at claude.com/marketplace/plugins/altimate-code. Its stated job is delegation: it hands dbt and data warehouse work to a separate tool named altimate-code, which the listing describes as a specialized CLI agent. CLI stands for command-line interface.

**Two names to keep apart.** "Altimate Code," in capitalized form, is the plugin's name in the marketplace. The lowercase, hyphenated "altimate-code" is the agent that receives the delegated work.

**What the agent carries.** The Altimate Code listing credits the altimate-code agent with "100+ purpose-built data tools." It names six areas that these tools cover:

- SQL analysis
- column-level lineage
- dbt build/test/run, meaning the building, testing and running of dbt work
- warehouse profiling
- FinOps, short for financial operations
- connectivity to databases and warehouses

**What it connects to.** For the last of those areas, the listing names seven systems: Snowflake, BigQuery, Redshift, Databricks, Postgres, MySQL and DuckDB.

**Whose claims these are.** The tool count, the six areas and the seven systems all come from the plugin's own marketplace listing. The figure "100+" is given there as a lower bound for the whole toolset, and it describes the altimate-code agent that the plugin delegates to.